An agent that reorganizes a photo studio's booking calendar makes dozens of tool calls per job. Its developer tried to rein in the whole job by shrinking the output cap, but the cap starts fresh on each call and says nothing about the total.

The Claude API has two separate controls here. `max_tokens` is a hard limit: Claude doesn't write past it, it covers thinking plus text, and in a tool loop each request has its own. A task budget has a wider scope, setting a target for the entire agent loop.

The difference in strength matters as much as the difference in scope, because a task budget is a target and `max_tokens` is a limit. For the calendar agent, the goal of sizing the whole job calls for a task budget, while `max_tokens` stays sized for what a single request must produce.